**Questions and answers on the graphing skill's workflow**

These answers concern the graphing skill in the claude-tag-data-viz plugin, part of Anthropic's anthropics/claude-tag-plugins repository, and its Python helper kit, chartkit.

**In what order does the skill have Claude work?**
There are four steps: study the data and decide what it deserves, infer colors from context, write a short script in the scratchpad, and render and inspect the output. The script imports chartkit, builds the figure in plain matplotlib or as a Recharts component for interactive output, calls `finish` (the function that adds the title, subtitle and caption), and saves.

**Why does the import need an absolute path?**
Claude's working directory is the user's project, so the skill requires the absolute path of its `scripts/` directory rather than a relative one. The real location replaces the placeholder below.

```python
import sys
sys.path.insert(0, "/path/to/graphing/scripts")
import chartkit as ck
```

**Does an interactive chart need a build step?**
It does not. The component uses plain `React.createElement` without JSX, takes its chart elements from `window.Recharts`, and is mounted with `ReactDOM.createRoot(document.getElementById("root")).render(...)`. The component string is then passed to `ck.write_html`.

**What must be set inside the component?**
Real colors from the theme have to be substituted in, and `isAnimationActive: false` has to stay in place so that the chart is complete as soon as the file opens.

**When does the typeface change?**
Charts use Inter by default. A different font is used only when the user names a typeface or when the destination has a documented brand font.